Open-ended key-value inputs and numeric lower bounds are two things to watch for when defining a Claude tool as a Java class. With the Anthropic Java SDK's default behavior, a tool class that has a `Map` field is refused, and so is a derived JSON schema that uses `minimum`. The refusal comes from a local schema check and takes the form of an `IllegalArgumentException`. The method that runs the check is `addTool()`, which accepts the tool class on the builder of the beta `MessageCreateParams` class.